Claude Campus Ambassador and Student Builder are the two options that Anthropic's education contact page offers to students. The page, at https://claude.com/contact-sales/education-plan, lists them under the label "For students:". The two are entered in different ways: a student applies to be a Claude Campus Ambassador, and a student signs up to be a Student Builder.